**How can I tell an expired Claude message thread from a conversation that will never work as a thread? Both give me `thread_not_found`.**

Look at what happens after the replay. On `thread_not_found`, the SDK helper replays: it sends the full conversation to start a new thread. If the continue request right after that replay returns `thread_not_found` again, the API can't store this conversation.

The helper's response depends on how you created it. With `continue_unthreaded` (Python: `unsupported_request_behavior="continue_unthreaded"`), it stops sending `thread` for that turn and every later one. Without the setting, it replays the conversation in full on every turn. Message threads are a best-effort beta feature of the Messages API, and the 404 itself doesn't say why the thread couldn't be continued.